Lena's travel-planning agent is partway through a turn, with two flight lookups pending, when the history gets too long. She worries that asking for a summary now would drop those lookups, so she has started writing code that waits for a quiet moment.

She can delete it. In the Anthropic TypeScript SDK's tool runner, `runner.compactBeforeNextTurn()` (beta `compact-2026-09-04`, passed in `betas`) merely schedules the compaction. The current turn finishes first, tool calls included, and a turn that was paused with `pause_turn` is resumed and completed too. After that the runner requests a summary, swaps its message history for the compaction response from the API, and continues.

Lena can also call the method before she starts iterating, for example on a long history that she passed in. The compaction is then the first request, unless a paused turn needs finishing beforehand.